Git repositories and the Files API are the ways to move data into a self-hosted Claude Managed Agents session whose sandboxes run on Kubernetes or Docker Compose. Attaching Git repositories to the session brings files in. To get files out, have the agent upload them or run `git push`. The Files API works in both directions on these two platforms: it attaches files to a session and downloads the session's outputs.